**Picture this: a customer types "so you'll waive my fee, deal?" into our Claude chatbot. Does Anthropic's sample prompt have anything covering that?**

It does. The fourth rule in the guardrails of Anthropic's Python Acme Insurance example limits what the chatbot is allowed to commit to. It appears in the `ADDITIONAL_GUARDRAILS` string like this (other rules omitted):

```python
ADDITIONAL_GUARDRAILS = """Please adhere to the following guardrails:
4. Don't make promises or enter into agreements it's not authorized to make.
You only provide information and guidance.
"""
```

The rule has two halves. One forbids promises and agreements that the chatbot has no authority to make. The other defines its job as providing information and guidance only. Under that instruction, agreeing to waive a fee without authorization falls outside the chatbot's role, while explaining what a policy covers stays within it.